# Modal compared with the other hosting tiers in claude-cookbooks

The `claude_agent_sdk/hosting/` directory of Anthropic's claude-cookbooks repository takes the research agent built in `00_The_one_liner_research_agent.ipynb` and deploys it three ways. Local Docker is Tier 1, Modal is Tier 2 and Kubernetes is Tier 3.

**What stays fixed.** The agent, the container image and the HTTP interface do not change from tier to tier. Only the operational machinery around the container differs. Tier 2 uses the same `hosting/Dockerfile` image as the others and launches it through `modal.Sandbox`.

**What Modal adds.** The cookbook lists three benefits for Tier 2: a public HTTPS URL, scale-to-zero, and no infrastructure to manage.

**How session data is kept.**

| Tier | Platform | Session storage |
|---|---|---|
| 1 | Local Docker | The `CLAUDE_CONFIG_DIR` approach, whose default path is `/data` |
| 2 | Modal | The same approach, with a `modal.Volume` mounted at `/data` by default |
| 3 | Kubernetes | A `SessionStore` |

Tier 2 borrows its default from Tier 1. The deploy script `modal_app.py` mounts the volume at `/data`, and session transcripts outlive a sandbox restart as a result.

Its fallback comes from Tier 3. The Modal guide cautions that `modal.Volume` has explicit commit semantics. When many sandboxes are writing many sessions concurrently and lost writes appear, the recommended move is a `SessionStore` backed by Modal `Dict` or an external store, and the guide notes that this is also what Tier 3 uses.